A Cowork project created from the intercompany folder keeps standing reference material attached in Claude Cowork. For intercompany reconciliation, that material is the foreign exchange (FX) policy, the materiality threshold and the journal entry (JE) template. All three stay with the project every close, ready for the next round of matching subledgers and drafting entries.